A developer at a publishing house turned on the Compliance API in March and is building a usage timeline for the company's Claude projects. His queries for January come back nearly empty, and he suspects a bug in his code.

The cause is how the Compliance API Activity Feed records events. This log of organization activity is not retroactive: it reaches back at most to the moment the Compliance API was first enabled for the organization, and nothing earlier is backfilled. His timeline should start at the enablement date.

One kind of record explains any stray January entries. For an organization enrolled in Access Transparency, Access Transparency events are recorded even while the Compliance API is off, so some of them can predate enablement. Their presence does not mean that other January activity was captured.